# The Meeting Service and Raw Video in the Zoom Meeting SDK for Linux

In the Zoom Meeting SDK for Linux, as described by the reference in the partner-built Zoom plugin (anthropics/knowledge-work-plugins), `IMeetingService` is the interface through which an app runs a meeting. Four of its methods perform actions and return an `SDKError`: `SetEvent(IMeetingServiceEvent*)` installs the meeting callback, and `Start(StartParam&)`, `Join(JoinParam&)` and `Leave(LeaveMeetingCmd)` start, join and leave a meeting. Two others read information. `GetMeetingInfo()` yields an `IMeetingInfo*`, and `GetMeetingStatus()` yields a `MeetingStatus`.

Individual features belong to controllers that the service hands out as pointers. Video control comes from `GetMeetingVideoController()` as an `IMeetingVideoController*`, and audio control from `GetMeetingAudioController()` as an `IMeetingAudioController*`. `GetMeetingRecordingController()` returns an `IMeetingRecordingController*`, `GetMeetingParticipantsController()` an `IMeetingParticipantsController*`, and `GetMeetingChatController()` an `IMeetingChatController*`.

Access to raw data requires host status, co-host status, recording permission from the host, or a recording token. That token corresponds to the `app_privilege_token` field of the `JoinParam4WithoutLogin` struct, the app privilege token for raw data. The struct's `userZAK` field takes a Zoom Access Key and its `onBehalfToken` field takes an on behalf token. All three are of type `const zchar_t*`.

Raw video has its own interface, `IZoomSDKRenderer`. Its methods `subscribe(uint32_t userId, ZoomSDKRawDataType)`, `unSubscribe()` and `setRawDataResolution(ZoomSDKResolution)` each return `SDKError`. Five resolutions are listed, rising from `ZoomSDKResolution_90P` through `_180P`, `_360P` and `_720P` to `_1080P`. An app reads the resolution with `getResolution()` and the user ID, a `uint32_t`, with `getSubscribeId()`.